**Compare the name before you install**

When you set up a Model Context Protocol (MCP) server to run on your own machine, check that the package name matches exactly the one given in that server's documentation. A near match is not good enough, because a similarly named package may come from someone else entirely and would run with your account's privileges. The attack this check guards against is typosquatting. No cheaper attack is available, so the comparison should happen before installation.